"I've added the hostname three times," writes a C# developer whose warehouse inventory agent keeps getting refused. His key is valid, yet a Claude API request from the agent's code returns status 400 with a message starting `Requests sent from a sandbox with restricted network access are not allowed to use this endpoint.`

His agent runs in a `limited` cloud sandbox on Claude Managed Agents (beta, header `managed-agents-2026-04-01`). He has been editing `AllowedHosts`, the C# and Go name for the setting called `allowed_hosts`, or `allowedHosts` in Java and PHP. No hostname added there will help, because the Claude API itself produces this refusal.

Whenever a call with a valid key returns one of the sandbox-restriction 400 or 403 messages, the fix is to move that call out of the sandbox. He should also leave networking as `limited`: with `unrestricted`, anything in the sandbox can leave it.